In a real-estate listings site, the Java method that writes property descriptions begins by calling `AnthropicOkHttpClient.fromEnv()`. It runs once per listing, so a bulk import builds thousands of clients.

An application using the Anthropic Java SDK should create no more than one client. Each client carries a connection pool and thread pools, and those are more efficient when requests share them. Building a client per listing creates new pools every time.

The fix is to build the client at startup and pass it to all code that calls the Claude API:

```java
AnthropicClient client = AnthropicOkHttpClient.fromEnv();

// reused for every listing
Message message = client.messages().create(params);
```

The `params` value is the `MessageCreateParams` for one listing. Code that temporarily needs different settings can call `client.withOptions()`, which reuses the same connection and thread pools.